**Code review: when should the loop end?**

A car rental company's pull request collects the files attached to a claude.ai project and exits when `data` looks short. The reviewer flags that condition.

For Claude Enterprise, the Compliance API's project and attachment lists can return fewer than `limit` entries, even zero, while `has_more` is `true`. Only `has_more` being `false` ends the loop. Each response includes an opaque `next_page` token to send back as the `page` query parameter; the `first_id`/`last_id` cursors of chats and the Activity Feed don't apply.

```python
import os
import requests

url = ("https://api.anthropic.com/v1/compliance/apps/projects/"
       "claude_proj_01KGp4eZNug9ri4kE35RSppq/attachments")
headers = {"x-api-key": os.environ["ANTHROPIC_COMPLIANCE_ACCESS_KEY"],
           "anthropic-version": "2026-10-21"}
params, items = {}, []
while True:
    response = requests.get(url, headers=headers, params=params)
    response.raise_for_status()
    body = response.json()
    items += body["data"]
    if not body["has_more"]:
        break
    params["page"] = body["next_page"]
```

This Python example uses plain HTTP and a Compliance Access Key with `read:compliance_user_data`.